**Can I validate Skill IDs with a regex?**

*The Skill ID I got from the Claude API looks like `skill_` plus a fixed run of characters. I was going to add a regex check and a fixed-width database column. Safe?*

That's not safe. The `id` on a `BetaSkill` object, which is what the beta Create Skill endpoint (`POST /v1/skills`) returns, is a string that uniquely identifies the Skill. A sample value is `skill_01JAbcdefghijklmnopqrstuvw`. Both the format and the length of these IDs may change over time, though, so a pattern or column width based on today's IDs could reject valid ones later. Save the string exactly as you receive it, and avoid assumptions about its prefix or size.